**`ant apply .` and look-alike files**

`ant apply .`, like `ant apply` with any directory, walks the tree to any depth and applies everything that resembles a Claude Managed Agents resource. Other tools share those names: conda has `environment.yml`, Kubernetes projects have `deployments/`, and Claude Code plugins overlap too. A cloned repo may also contain files its user never read. With the Anthropic CLI (2.18.0 or later), name the files you wrote, and pass a directory only when the whole tree is wanted.

```sh
ant apply agents/summarizer.md environments/cloud.yaml
```